`"thinking.type.disabled" is not supported for this model.` opens the 400 error that Claude Opus 5.6 returns when a Messages API request contains `thinking: {"type": "disabled"}`. Code written for a model such as Claude Opus 5 may still send that setting. Either change the type to `"adaptive"` or remove `thinking`. Where thinking was disabled to save tokens, lower the effort level, which controls how much the model thinks. In Python:

```python
client.messages.create(
    model="claude-opus-5-6",
    max_tokens=16000,
    output_config={"effort": "low"},
    messages=[{"role": "user", "content": "..."}],
)
```